Reviewing October 2026 session logs for a wine-shop buying agent, a developer finds that its web access tightened on separate occasions, although nobody edited the agent. She wants dates to match against the logs.

The agent runs on Claude Managed Agents, which took up the organization settings on the Claude Console's **Capabilities** page in stages during 2026:

| Setting | Timing |
|---|---|
| **Allow web search** | followed since October 6 |
| Web search domain restrictions | followed since October 14 |
| Web fetch domain restrictions | announced October 20 |

If the shop's organization had those settings in place, narrower search results from October 14 point to the web search domain restrictions, and refused page loads around October 20 point to the web fetch ones. The organization's domain restrictions apply together with the `allowed_domains` or `blocked_domains` list on the agent's `web_search` or `web_fetch` tool.